An engineering manager runs a pilot in which a dozen colleagues use an AI coding tool with shared instructions. Her director asks whether this kind of setup has ever grown past a single team, and wants numbers.

One figure she can cite comes from Man Group, a regulated investment firm. The description of Tushara Fernando's Code with Claude London session, "Building signals that trade themselves," says that the firm's governed skills framework and core data layer for Claude Code had been scaled across about 750 developers and quants (quantitative researchers) and more than 100 skills. These two components are what taught Claude Code how Man Group's quants have worked for decades. In her reply she should keep the numbers as written, "~750 developers and quants and 100+ skills," since the first is approximate and the second is a floor, and attribute them to the session description.